Deduplication on `id` keeps a Security posture read loop from storing a Compliance API Activity Feed activity twice. It is required, because consecutive runs re-read overlapping look-back windows. In pseudocode, the step looks like this:

```text
for activity in page.data:
  if activity.id is not in stored_ids:
    store(activity)
    add activity.id to stored_ids
```

To confirm it works, let the loop store a new activity and then run the loop again. A correct loop does not store that activity a second time.